**Receiving raw video or share frames in the Zoom Video SDK for Linux**

An application that consumes raw video or shared content needs a sink that is told about incoming frames and about the raw data turning on or off. In the Zoom Video SDK for Linux, frames arrive as `YUVRawDataI420*` (raw I420 data) in `onRawDataFrameReceived`, and state changes arrive in `onRawDataStatusChanged` as a `RawDataStatus` of `RawData_On` or `RawData_Off`. The interface that declares both callbacks, per the Zoom plugin's reference in anthropics/knowledge-work-plugins, is `IZoomVideoSDKRawDataPipeDelegate`.

```cpp
virtual void onRawDataFrameReceived(YUVRawDataI420* data) = 0;
virtual void onRawDataStatusChanged(RawDataStatus status) = 0;
```